Arjun's infrastructure team already manages its own encryption keys in a cloud key service, and he wants the data stored for a new Claude project area to be encrypted with one of them.

This is what the `external_key_id` parameter does in the Claude API's Create Workspace endpoint (`POST /v1/organizations/workspaces`, beta organization API). It takes the ID of a customer-managed encryption key (CMEK) configuration, which Arjun first creates with the External Keys API. Once it is set, data stored for the Workspace is encrypted with the referenced key.

```json
{"name": "Claims Tools", "external_key_id": "<key configuration ID>"}
```

Two conditions apply. CMEK must be enabled for his organization before he can set the field. The field is also write-once: an attached key cannot be detached or replaced, so Arjun confirms the ID before sending the request.